Claude Opus 5.6 is where most workloads on Claude Platform begin. Anthropic built it for two kinds of work: agentic coding that runs for a long time, and knowledge work. Its model ID is `claude-opus-5-6`. The recommendation covers most workloads and not all of them. A project that needs the lowest latency and price is pointed to Claude Haiku 5.5, and one that needs the highest available capability is pointed to Claude Fable 5.2.